**Directory suggestions beyond `/add-dir`**

Getting directory paths suggested for a slash command was something Claude Code's `/add-dir` command already did before July 9, 2026. On that date, version 2.1.206 extended the same kind of suggestions to a second command so the two behaved alike. The command that received them was `/cd`.